A game studio's IT admin has limited which plugin catalogs engineers can install from in Claude Code. Then she watches a gameplay programmer launch Claude Code with an extra command-line option that pulls in an experimental agent for that one session, with no installation step at all.

Loading something this way is called sideloading, and the managed setting `disableSideloadFlags` addresses it. With the setting on, Claude Code rejects at startup the flags that would sideload a plugin, an agent or an MCP config for a single run. She adds it to managed settings, the policy that the platform or IT admin owns:

```json
{
  "disableSideloadFlags": true
}
```

The sideload block doesn't cover skills and agents kept in a home directory or in a repo's `.claude/` folder. A separate managed setting, `strictPluginOnlyCustomization`, blocks those.